**I copied my batch curl command over to Claude Platform on AWS and kept the bearer-token header with my Anthropic key. Is that how auth works there?**

The curl example for creating a Message Batch on Claude Platform on AWS doesn't use a bearer API key. It signs the request with AWS SigV4, using your AWS credentials. Replace the `Authorization` header with these options:

```bash
--aws-sigv4 "aws:amz:$AWS_REGION:aws-external-anthropic" \
--user "$AWS_ACCESS_KEY_ID:$AWS_SECRET_ACCESS_KEY" \
-H "x-amz-security-token: $AWS_SESSION_TOKEN"
```

The `--aws-sigv4` value names your region and `aws-external-anthropic`, `--user` passes the access key ID and secret access key, and the header carries the session token. Send the request to `https://aws-external-anthropic.$AWS_REGION.api.aws/v1/messages/batches`, with the `anthropic-version: 2026-10-21` and `anthropic-workspace-id` headers.